**Q: What kinds of typos make the Claude for M365 add-in reject an OpenTelemetry collector address? I entered just the host name and port.**

That entry is one of them. The Claude add-ins for Excel, PowerPoint, Word, and Outlook refuse an `otlp_endpoint` address with any of these format faults:

- It is not a valid URL. A space in or just after the host name makes it invalid.
- Its scheme is neither `https://` nor `http://`. A host name and port without `https://` triggers this, because the browser reads the host name as the scheme.
- It leads to the add-in's own server, which happens when `https://` is left out or a stray space follows `https:`.

An address containing a user name or password is refused too. Enter a full base URL such as `https://otel-collector.example.com`.